**The `search_result_location` citation in the Claude Messages API**

When a Messages API request supplies `search_result` blocks (your own text, labeled with a source and title) and enables citations, a supported model such as `claude-opus-5-6` marks the text it draws from them with citation objects. Every such object has the `type` value `"search_result_location"` and six further fields: `source`, `title`, `cited_text`, `search_result_index`, `start_block_index` and `end_block_index`.

Two fields identify the document. The `source` string and the `title`, which is a string or null, are taken from the search result you sent. A third, `search_result_index`, gives that result's position in the request.

The remaining three describe the passage. A search result's `content` is an array of text blocks, and the citation selects a slice of it. Counting from 0, `start_block_index` names the first block cited. The range stops just before `end_block_index`, which is exclusive and always the larger of the two numbers. A result with one text block is therefore cited as 0 and 1:

```json
{
  "type": "search_result_location",
  "cited_text": "To get started: 1) Sign up for an account, 2) Generate an API key from the dashboard, 3) Install our SDK, 4) Initialize the client with your API key.",
  "source": "https://docs.company.com/quickstart",
  "title": "Getting Started Guide",
  "search_result_index": 1,
  "start_block_index": 0,
  "end_block_index": 1
}
```

The `cited_text` string is the complete text of that slice, the same as `content[start_block_index:end_block_index]` joined together. However long the slice is, `cited_text` does not count toward output tokens.